**Q: The connector dialog has a "Tunnel OAuth configuration" option. Since my MCP server sits behind a Claude Enterprise MCP tunnel, I turn that on, right?**

Not in the standard procedure, where it stays off even though the server is tunneled. The Owner does this in claude.ai:

1. Open **Organization settings > Connectors** and click **Add** or **Add connector**.
2. Pick the custom connector option, and select **Web** if asked for a type.
3. Enter the connector URL, check or enter the name, and choose the authentication settings.
4. Click **Add** with **Tunnel OAuth configuration** off.

One exception matters. If your OAuth authorization server is inside your network, or its source-IP allowlist blocks Anthropic, these steps may not apply, so work out which OAuth case you have first.